An end-to-end test for a marina operator's admin tool counts the security controls shown in claude.ai, counts those returned over the API, and asserts that the numbers are equal. It fails, and the developer suspects a parsing bug.

The assertion is the likelier fault. The tool calls the Compliance API's Security posture results endpoint, which reports current results for controls, Anthropic's recommended settings and practices. Its response omits some controls. It also omits some attestations, the statements that people record about how the organization stands on a control. As a result, the Security posture page, the endpoint and the Activity Feed (the record of changes over time) don't always show the same thing.

Drop the equality check, and don't treat an item that appears on the page or in the feed but not in the response as proof of a defect.